Container data from Claude's code execution tool is retained for up to 30 days. The tool lets Claude run Bash commands and manipulate files during a Messages API conversation, and that work happens in server-side sandbox containers. The retention period covers execution artifacts, uploaded files and outputs, and it applies to all data processed within the container environment. A file that Claude writes to `/tmp/number.txt` inside the container, for example, falls under this 30-day limit.